Warnings or gotchas encountered, environment and configuration quirks, testing approaches that worked, code style patterns followed, and Bash commands used or discovered are five kinds of learning that a Claude Code session can leave behind. Claude is told to go through them while asking which missing context would have helped it work more effectively. This review is the Reflect step that opens `/revise-claude-md`, the command from Anthropic's claude-md-management plugin for recording session learnings in CLAUDE.md.